**Can I smoke-test our new Claude storage bucket by replaying a sample of production prompts?**

Use throwaway requests instead. With Enterprise Frontier Safeguards (EFS, in beta), customer-owned storage keeps a workspace's Sealed Safety Data in an Amazon S3 bucket in your own cloud account, but the change doesn't apply at once. Send test requests with no sensitive data until new objects appear under `slab/` or `safeguards-data/slab/`, then stay on test requests for 10 more minutes. Anthropic's servers don't all pick up the change together, so Sealed Safety Data from a request in that window might go to Anthropic-managed storage.

This check fails if another workspace already writes to the bucket. In that case, ask your Anthropic account team before sending real traffic.